# Questions from engineers starting to run several Claude Code sessions

**How many sessions should I have going?**
Anthropic's Claude Code team points to 3–5 in parallel, with every session in its own git worktree, an isolated working copy of the repository. The team regards this as the largest productivity gain, and worktree support is built into Claude Code natively.

**We use Perforce. Are we left out?**
No. For version control systems other than git, such as Perforce, Mercurial and SVN, you define `WorktreeCreate` and `WorktreeRemove` hooks in your `settings.json`, and they provide the same isolation.

**I keep losing track of which terminal is which. What helps?**
Give the worktrees names, color-code your terminal tabs and add shell aliases like `za`, `zb` and `zc` to hop among them. Terminal notifications tell you when any Claude is waiting on you. A dedicated "analysis" worktree, kept only for reading logs and running queries, is also common among engineers.

**Is a second session useful for anything besides more coding?**
It can act as a reviewer. Have one Claude write a plan, then start another Claude to critique that plan in the role of a staff engineer.

**One of my sessions has gone off track. Should I nudge it back?**
Re-plan instead. As soon as a task goes sideways, return to plan mode, which **Shift+Tab** cycles into, and rework the plan rather than correcting course mid-stream.

**How can I tell what a given session supports?**
Run `/help` inside it to list what is actually available there.